**Worked example: scoring support calls with Zoom Scribe**

A developer has stored recordings of customer-support calls and wants a quality score for each. She has read blog material that shows Zoom Scribe in customer-support QA pipelines and assumes that Scribe will return the scores. The Scribe skill of the partner-built Zoom plugin for Claude, published in anthropics/knowledge-work-plugins, leads to a different design.

*Is the idea sound?* It is. The skill lists customer-support QA pipelines among the workflows that some AI Services and Scribe blog material describes, together with post-call summaries, ticket enrichment, compliance logging, searchable archives, and sentiment or keyword-driven downstream analytics. It calls them valid architectural use cases while stating that they do not widen the currently documented Scribe endpoint surface.

*Which product handles the recordings?* Her input is stored files, which matches `scribe`, the file/storage transcription service. Had she needed live media stream ingestion, the guardrail would name `rtms`. Participant bot capture or raw recording would mean Meeting SDK Linux.

*Where does the score come from?* Under the skill's implementation rule, `scribe` generates the transcript and her own downstream pipeline does the QA scoring. Sentiment, classification or summarization would belong in that pipeline too. She should not assume that an undocumented analytics or real-time endpoint exists merely because blog wording hints at one.

*What might change later?* The skill's watchpoints apply to her integration: storage providers beyond `S3`, request field names in `config`, webhook signature header conventions, response summary/file schemas, and language / output-format support.